**Archiving a tunnel by ID**

Archiving a tunnel through the Claude API's organization endpoints means sending a POST request to that tunnel's path with `/archive` added at the end. The tunnel's ID replaces `{tunnel_id}`:

```
POST /v1/organizations/tunnels/{tunnel_id}/archive
```

This route carries a Deprecated label in the Claude API reference, where it appears on the MCP Tunnels page under the name Archive Tunnel.